Which savings could make the answers worse? A public library's developer needs to know before touching the reading-recommendation service, which runs on the Claude API and which librarians have come to trust.

The cost levers on the Claude API fall into two kinds:

- **Free wins** lower what you pay without lowering output quality. They are prompt caching, input-token hygiene (including a prompt audit), loop hygiene, output-token hygiene and batch processing.
- **Tradeoffs** exchange cost for intelligence. They are budgets, effort, model choice and multi-model architectures.

The developer can label each item in the backlog accordingly. Caching the standing instructions and trimming needless input are free wins, so recommendation quality stays intact. Reducing effort or handing simple requests to a second model are tradeoffs, because each changes what the model can do. One caution applies to the first group: batch processing preserves quality but adds latency.